To enumerate an organization's Workspaces through the Claude API, send an HTTP GET request to the path `/v1/organizations/workspaces`. Results arrive one page at a time, so an organization with more Workspaces than fit on a page needs several requests to see them all. The operation is named List Workspaces, and on the Claude API host its full URL is `https://api.anthropic.com/v1/organizations/workspaces`.